**What the enforced update restart in Claude Desktop waits for**

The enforced restart is the restart Claude Desktop performs when a downloaded update is still uninstalled at the end of the enforcement window, 72 hours by default. Two conditions postpone it: Claude is working on a task, or the update server gives no answer. Both hold in every configuration. Setting `autoUpdaterEnforcementHours` shortens the window and drops the wait for user inactivity, but it does not remove either of these two conditions.